**The one-liner research agent**

The one-liner research agent is the recipe to begin with in the Claude Cookbook's Agent SDK series, a set of Python notebooks for the Claude Agent SDK. After it, a reader works forward through the remaining notebooks in order. The order matters because each notebook builds on the one before it and introduces new concepts and capabilities.